**Q: Will the Python chatbot in Anthropic's customer support agent guide keep looping through tool calls until Claude is finished? And what about turns with no tool at all?**

A: It does not loop. The code handles one tool round per user input: it runs the tool, makes one follow-up request, and expects text back.

When Claude answers without a tool, the bot finds the first text block, saves it as an assistant message and returns it:

```python
text_block = next(
    (block for block in response_message.content if block.type == "text"), None
)
if text_block is not None:
    response_text = text_block.text
    self.session_state.messages.append(
        {"role": "assistant", "content": response_text}
    )
    return response_text

raise Exception("An error occurred: Unexpected response type")
```

That exception is raised in two situations: when a first response that does not end in a `tool_use` block has no text block, and when the follow-up after a tool result has none.